When a Claude subscriber's settings page shows nothing about API credits, the first thing to consider is eligibility, because ineligible subscribers aren't shown that option. Qualifying takes a Max, Ultra, or Team plan that is active and in good standing, plus 7 days on an eligible plan for new subscribers. If you believe you meet those conditions and the **API credits** section on claude.ai is still absent, contacting support is the next step.